Claude in Microsoft Foundry, when hosted on Azure, lets customers choose where inference is processed. Inference is the computation in which a model produces its response to a request. Anthropic's general availability announcement names a US data zone as one of the choices and says it is meant for teams with data residency requirements.